# Handover Note: An Invoice-Reading Service on Amazon Bedrock with Claude Opus 4.5

You are inheriting a service that sends scanned invoices to Claude Opus 4.5 through Amazon Bedrock and stores the summaries that come back. Four things about the model shape the work ahead.

**How the model is addressed.** Bedrock serves Claude Opus 4.5 on the `bedrock-runtime` endpoint, which covers the InvokeModel and Converse APIs. Calls there use a Bedrock-style model ID:

```
global.anthropic.claude-opus-4-5-20251101-v1:0
```

**What goes in and what comes out.** Claude Opus 4.5 reads text and images and replies in text, which suits scans in and summaries out. Its context window holds 200K tokens, or roughly 150k words. The maximum output is 64K tokens, a figure that describes the synchronous Messages API limit.

**What the model knows.** Two dates apply. The reliable knowledge cutoff, meaning the date through which the model's knowledge is most extensive and reliable, is May 2025 for Claude Opus 4.5. Its training data cutoff is later, August 2025. Treat May 2025 as the date to plan around when a summary depends on background knowledge.

**Where the model is in its lifecycle.** Claude Opus 4.5 came out on November 24, 2025. It is a deprecated model on the Claude API, with a deprecation date of November 23, 2026 and a retirement date of January 22, 2027. Deprecated means that the model remains functional but is no longer recommended, so working requests are not a sign that it is still the model to build on.